Midway through a debugging chat, a user of a deployment helper on Claude Fable 5.2 pastes a live database password. The developer hesitates to cut it from the history, having learned that editing earlier turns damages the model's stored reasoning.

The password should come out. Preserved thinking ties every `thinking` block to the conversation that preceded it, so changing an earlier message loses the reasoning after that point (`drop_block`) or fails the request (`error`). Removing earlier content is therefore discouraged, with an explicit exception: do remove a secret, personal data or injected text.

The exception does not cover savings. The same helper also snips old log output to shrink requests. Snipping, pruning old tool results and removing content after a cache breakpoint in order to save cost are prefix surgery, a Tier 4 cause. No workaround exists, so that habit has to stop.